**Questions and answers on tab names in 3-statement templates**

The answers below come from the 3-statement-model skill in Anthropic's anthropics/financial-services repository, which lists common tab names and what Claude should look for on each.

*A tab is labeled P&L. What does it hold?*
The Income Statement, which may also be named IS or Income Statement. Its counterparts are BS or Balance Sheet, and CF, CFS or Cash Flow for the Cash Flow Statement.

*What would a PP&E tab contain?*
The Depreciation & Amortization Schedule. DA, D&A and Depreciation are other names for the same tab.

*And a tab named DTA?*
The Net Operating Loss Schedule, also found under NOL or Tax.

*Which other supporting schedules are common?*
The Working Capital Schedule appears as WC or Working Capital, and the Debt Schedule as Debt or Debt Schedule. A missing one is not unusual, because not every template includes every schedule.

*Where are errors monitored?*
On the error-checking dashboard, commonly called Checks, Audit or Validation.

*Where do driver assumptions live?*
On a tab named Assumptions, Inputs or Drivers. Assumption drivers in the Assumptions tab are one of only two places the skill allows hardcoded numbers, the other being historical actuals. All projections, roll-forwards, linkages and subtotals must be Excel formulas.

*How can a reader spot cells that connect tabs?*
Under the skill's default palette, cross-tab links have green `#008000` font on white. Inputs have blue `#0000FF` font on light grey `#F2F2F2` or white, and formula cells have black font on white.